Over a year of contract work on a dental-supply ordering assistant, a tide-chart app and several smaller jobs, Ben collected more `ant` CLI sign-ins than he can remember. His method for finding them has been to browse the configuration folder and open files one at a time.

The `ant` CLI, the Claude API's command-line tool, stores every sign-in under a profile and has two commands for inspecting them. `ant profile list` shows the profiles, and `ant profile get` reads a single one named with `--profile`:

```bash
ant profile list
ant profile get --profile other-ws
```

Ben runs the first to recover the names and the second to look at one of them, here `other-ws`. A different question, namely which credential source and workspace a command will actually use, is answered by `ant auth status`, which also prints the active profile.